On the train home, Anjali follows a Claude Code session from her phone. The session goes quiet, and she cannot tell whether it is condensing the conversation or has lost its connection.

Claude Code 2.1.224 improved Remote Control, the feature through which web and mobile clients attach to a session. Attached clients now see compaction progress and the post-compaction boundary instead of a silent pause, and `/clear` resets propagate to them. Connection failures show a persistent failure indicator with details and a reconnect shortcut, where earlier versions showed only an 8-second toast.

The release also changed cleanup. When a fresh session is created after compaction or `/resume`, Remote Control archives the stale server session instead of leaving a dead one listed. Anjali gets these behaviors by updating Claude Code to 2.1.224 or later.